**Q: What are the four Ds? Someone mentioned them in a workshop and I only remember "delegation."**

The other three are Description, Discernment, and Diligence. Together with Delegation, they make up the 4D framework of AI Fluency, which Claude Academy teaches in its "Collaborating with AI" collection.

For an introduction to all four, go to "AI Fluency: Framework and foundations", which uses the 4D framework to teach effective, efficient, ethical, and safe collaboration with AI. If you would rather see what AI fluency looks like as concrete behavior, the tutorial "The 4 Ds of AI Fluency — Behavioral Indicators" lists the behaviors and pairs them with tactics for daily work. The full list, in order, is Delegation, Description, Discernment, Diligence.